**Do Access Transparency triggers differ between AWS, Google Cloud and Claude Platform itself?**

By one item. Access Transparency records Anthropic personnel access to the data it covers. It turns on one workspace at a time and can't be turned off afterward.

On Claude Platform, Claude Platform on AWS, and Claude Models on Google Cloud (Anthropic managed), two actions trigger it: turning on Enterprise Frontier Safeguards (EFS, in beta) for the workspace, or attaching a customer-managed key.

Claude Platform and Claude Models on Google Cloud (Anthropic managed) have a third trigger: turning off Anthropic Human Review for the workspace, which an Organization Admin can do once the EFS terms are accepted.

If you offer EFS to your customers, different rules apply only in the organization carrying their traffic.